Marisol teaches seventh-grade science and has two recurring problems. Her students sit at very different levels, so one worksheet never suits the whole room, and she rarely gets feedback on how a lesson went. She would like one tool that handles both.

Claude for Teachers is the Anthropic product that fits, because it is meant to help teachers be more effective in the classroom and does both of these jobs. For planning, Marisol gives it the class data she already keeps, and it plans differentiated lessons, meaning lessons with different work for each group of students. For feedback, it coaches her teaching from each day's lesson, on a schedule she sets. Claude for Teachers is free for verified US K-12 educators.